**"Is this a problem?" Triage and Launch Watcher (Claude for Legal)**

"Is this a problem?" Triage is an agent in the `product-legal` plugin of Anthropic's Claude for Legal repository (anthropics/claude-for-legal). It gives a fast answer to the quick Slack question by pattern-matching the user's calibration, and it runs with this command:

```
/product-legal:is-this-a-problem
```

Launch Watcher belongs to the same plugin but is a scheduled agent. It watches the launch tracker for upcoming launches that need legal review. What either agent produces is a draft for attorney review, not legal advice.